An ECS task, EC2 instance, or Lambda function that authenticates to the Claude API with STS tokens under Workload Identity Federation (WIF) needs AWS permission to ask STS for a token. That permission goes on the IAM role the workload runs as, in the form of this policy:

```json
{"Version": "2012-10-17", "Statement": [{"Effect": "Allow", "Action": ["sts:GetWebIdentityToken"], "Resource": "*"}]}
```

Its one statement allows a single action, `sts:GetWebIdentityToken`.